**Giving a research subagent web tools**

To let a subagent search and fetch web pages, the Claude Cookbook's specialist-team example for Claude Managed Agents (beta) lists the two web tools by name. The `prospect_researcher` agent is created in Python with this `tools` value, where `web_search` and `web_fetch` sit inside `configs` on an `agent_toolset_20260401` entry:

```python
tools=[
    {
        "type": "agent_toolset_20260401",
        "configs": [{"name": "web_search"}, {"name": "web_fetch"}],
    }
]
```

Its teammates `case_study_picker` and `pricing_modeler` work from local files. They are given the same toolset type, and their entries omit the `configs` key: `tools=[{"type": "agent_toolset_20260401"}]`.